`anthropic-version` and `anthropic-beta` are the two optional headers defined for List Session Threads in the Claude API's beta Managed Agents API on Amazon Bedrock. `anthropic-version` takes a string, and `anthropic-beta` takes an array of AnthropicBeta values. Anthropic's example request to `GET /anthropic/v1/sessions/{session_id}/threads` sends both of them, with these values:

```
anthropic-version: 2026-10-21
anthropic-beta: managed-agents-2026-04-01
```